To work on a Supabase database, Claude has `execute_sql` for running SQL and `apply_migration` for applying a migration, plus three listing tools called `list_tables`, `list_extensions` and `list_migrations`. Alongside them sit `query_logs`, `get_issues` and `get_advisors`. These eight tools are part of the Supabase connector offered in the Claude marketplace.